**Q: Claude Agent SDK: I want my test command to run with no approval prompt, but I don't want to wave through all of Bash. Possible?**

Yes. Permission rules can be scoped to part of a tool rather than the whole tool. A rule names the tool and puts the specific command in parentheses:

```
"Bash(npm test)"
```

That rule auto-approves the command `npm test`. Compare it with auto-approving plain `Bash`, the built-in tool for shell commands, scripts, and git operations as a whole. Scoping lets the agent run your test suite freely without the rule covering other shell commands. Other patterns exist too, and Claude Code's permission rule syntax reference describes them.